**Averaged grader scores and their weights**

Averaging is the simple method that the Claude Academy course "Claude with Google Cloud's Vertex AI" uses to merge a model grader score with a code grader score when evaluating generated code. In Python it is one line:

```python
score = (model_score + syntax_score) / 2
```

The average gives equal weight to content quality, reflected in `model_score`, and technical correctness, reflected in `syntax_score`. These weights can be adjusted according to what matters more for a specific use case.